# Building `config/mcp-proxy.yaml` line by line

Tomás is setting up the Claude Enterprise MCP tunnel stack with Docker Compose, and he has one internal MCP server to expose. The component that connects to that server is `mcp-proxy`. On Docker Compose, its fields live in `config/mcp-proxy.yaml`. They configure `mcp-proxy` itself and have nothing to do with a forward proxy.

He begins with `routes`, the one field that he can't skip. It has no default value. Each entry maps a route name to an address of the form `scheme://host:port`, and the address carries no path.

```yaml
routes:
  inventory: https://inventory.corp.example:8443
```

Because the scheme is `https://`, the proxy needs a way to verify the server, and there are two choices. `upstream.tls.include_system_cas: true` trusts public CAs plus any CA added to the image, and it is `false` unless he changes it. `upstream.tls.ca_file` names the path of a CA bundle and has no default. The inventory server's certificate comes from a company CA that isn't in the image, so Tomás picks `ca_file`. A dot in a field name marks a nested key, which he writes as indentation.

```yaml
routes:
  inventory: https://inventory.corp.example:8443
upstream:
  tls:
    ca_file: /certs/corp-ca.pem
log_level: debug
```

The path has to exist inside the proxy's container, so he adds the bundle as a read-only bind mount on the `mcp-proxy` service.

For the first run he wants more output than the default `log_level` of `info`, so he sets `debug`. The other accepted values are `warn` and `error`.

His last step is to check the spelling of every key. A typo such as `loglevel` would be an unrecognized key, and the proxy doesn't start when its configuration holds one.